# Testing a telemetry destination in the Claude API

An organization that has registered a telemetry destination can check delivery to it with one Claude API request:

```
POST /v1/organizations/telemetry_destinations/{destination_id}/test
```

The request makes the API send a test span to the destination and report how the destination answered. Exactly one span goes out, and its name is `anthropic.test`. It travels with the headers registered for that destination, so the test exercises those headers along with the destination itself. There is one attempt and no retry, which means the result describes a single delivery.

A test leaves the destination as it found it. The configuration, the `state` field and the `delivery_health` field are the same after the test as before, whether the span arrived or not. The destination does not have to be enabled either, because the endpoint also accepts a disabled destination.

The answer comes back as a `TelemetryDestinationTestResponse` object with two fields. The top-level `type` is always `"telemetry_destination_test"`, and `result` holds the outcome. After a successful test the body reads:

```json
{
  "result": {
    "type": "success"
  },
  "type": "telemetry_destination_test"
}
```

The `result` field takes one of two shapes. A `TelemetryDestinationTestSuccess` object has `type: "success"` and means that the destination answered the test span with a 2xx status. Any other outcome produces a `TelemetryDestinationTestFailure` object with `type: "failure"`, which means that the span was not delivered. The failure shape adds an `error` string that gives the reason. The outer `type` names the kind of response, and the inner `result.type` tells whether delivery worked.